# Two proxies, two TypeScript configurations: a comparison

A team upgrades to `@anthropic-ai/sdk` v1 and `ant` 2.0.0, the releases that use Claude API version `2026-10-21`. Both now deliver the API key as `Authorization: Bearer <key>` where earlier versions used `X-Api-Key`. Direct calls keep working, since the Claude API accepts either header. The team's two proxies need separate treatment.

**Proxy A reads the caller's key from `X-Api-Key`.** The TypeScript client holds the key. If the proxy keeps its current behavior, the client sets the old header and suppresses the new one:

```typescript
const client = new Anthropic({
  apiKey,
  defaultHeaders: { "X-Api-Key": apiKey, Authorization: null }
});
```

Without `Authorization: null`, the key would travel in both headers. These defaults do not reach the environment work poller and worker, which are given their own key and leave both default headers out of their requests.

**Proxy B adds the credential itself.** Here the client has no key and must declare that on purpose. SDK v0 allowed two spellings in `defaultHeaders`, and v1 keeps one:

```typescript
// v0 only
new Anthropic({ defaultHeaders: { "X-Api-Key": null } });

// v0 and v1
new Anthropic({ defaultHeaders: { Authorization: null } });
```

**The scripts.** Some `ant` jobs reach Proxy A through `ANTHROPIC_BASE_URL`, and others through `--base-url`. Their key becomes a bearer header whether it comes from `ANTHROPIC_API_KEY` or is piped to `--api-key-stdin`. The recommended change for those jobs is to make Proxy A read `Authorization`. Adding `--debug` shows the new form in the request log as `Authorization: Bearer <REDACTED>`.